500 is the maximum number of skills that one Claude Managed Agents (beta) session supports. In a session with multiple agents, the figure is computed by combining the skills (filesystem-based expertise resources) of all the agents and removing duplicates. If two agents both attach `xlsx`, for example, it adds one to the total. The limit therefore applies per session rather than per agent.